**With no interactive interface in `claude -p`, how do commands like `/model` or `/mcp` work, if at all?**

In Claude Code's non-interactive `-p` mode you give the value directly as an argument. Five commands accept this form: `/model`, `/effort`, `/fast`, `/color`, and `/rename`. For instance, `/model sonnet` supplies `sonnet` as the value. The `/mcp` command behaves a little differently: with no argument, it prints a text summary of MCP server status.

```bash
claude -p "/mcp"
```

These forms still follow each command's own availability notes, so being in `-p` mode doesn't lift any condition attached to a particular command.